A lecturer wants to hand out a solution to an olympiad problem, but the correct argument he has is long and follows the winding order in which it was found. The math-olympiad skill, in Anthropic's claude-plugins-official repository, treats correctness and elegance as separate steps.

Only after a proof passes verification does the skill launch a fresh presentation agent. That agent receives the verified proof and finds the cleanest way to state it. Using `references/presentation_prompts.md`, it asks what the simplest wording is, which lemmas to inline, whether anything is overkill, and whether a 3-line hindsight proof exists. The skill's reason is that the order of discovery is rarely the best order of presentation. The output is a LaTeX-formatted proof, also compiled to PDF if `pdflatex` is available. The skill's model tier defaults skip this pass for Haiku.